Away from his laptop's dev setup, the solo maker of a crossword app gets a request from a solver to detach her Claude account. He has a browser and the Admin role, and that is enough.

Her link is a sign-in connection from signing in with Claude, and the Claude Console unlinks it by connection ID. After opening the app from the OAuth apps page, he does three things:

1. On **User events**, he finds her `sub`, the identifier from her ID token claims, and copies her most recent **Connection ID**.
2. On **Overview**, he finds the row with that ID.
3. He selects **Unlink** from the row's menu and confirms.

An unlink can't be undone. If the ID isn't there, he asks her to unlink on claude.ai. Signing in with Claude is a Beta Service that can change and might not suit production use.